A member `tool_use` block is how Claude requests one action from the browser use tool on Claude Platform. Its `name` identifies the member tool, meaning the individual browser action, and it also carries `"toolset_name": "browser"`. A response can hold one such block or several, and it ends with `stop_reason: "tool_use"`. This block, as returned by `claude-opus-5-6`, asks the application to read the current page:

```json
{
  "type": "tool_use",
  "id": "toolu_01UvHU5cDyTZ2vXKf5wCkPqR",
  "name": "read_page",
  "toolset_name": "browser",
  "input": { "filter": "interactive" }
}
```